Adding a calendar that already exists to a user's own calendarList in Zoom is done with this request, whose operation ID is `InsertcalendarList`:

```
POST /calendars/users/{userIdentifier}/calendarList
```

A GET to that path returns the calendars in the list (`ListcalendarList`). Appending `/{calendarId}` targets a single calendar there: DELETE removes it from the list (`DeletecalendarList`), PATCH updates it (`PatchcalendarList`) and GET fetches it (`GetcalendarList`). All five belong to the calendar list tag of the Zoom Calendar API, as recorded by the Zoom plugin in anthropics/knowledge-work-plugins.